A branch manager reads a line in a prep document about a client's plan to retire early and wants to know which conversation it came from. In Anthropic's Claude for Financial Advisors plugin, the `/pre-meeting` skill tells Claude to cite anything sourced from the meeting-intelligence tool by meeting date, adding the meeting ID if the tool returns one.

The manager may also assume that because Zocks, the skill's example tool, integrates with other systems, Claude can credit those systems for what Zocks returns. The skill forbids this: Claude must never attribute to a CRM or planning source a fact that the Zocks MCP (its connector) didn't itself return. The stated reason is that Zocks's tools expose only Zocks's own meeting data, not the systems Zocks integrates with.